**Where is search results support Messages-only?**

*Just the platform names, please, and whether models are restricted there.*

Four platforms list Claude's `search_result` blocks for the Messages API alone:

- Microsoft Foundry
- Amazon Bedrock
- Amazon Bedrock (bedrock-runtime)
- Claude Models on Google Cloud (Google managed)

Models are not restricted: the status on each is Available for all models. None of the four has a Managed Agents entry for this feature. On these platforms you supply your retrieved passages through the Messages API, either in a tool result or directly in a user message, and set `citations.enabled` to `true` to get citations that carry your source and title.